Dictation in Claude for M365 with a Claude account sign-in needs a connection to Anthropic's transcription service, and Anthropic's server at `pivot.claude.ai` opens it. To do so, the server uses a credential that the Office add-in sends to it while the user is dictating. The same credential accompanies the feature-flag requests to `claude.ai`, through which the add-in learns which features to display. In both cases the credential is the user's Claude account token.